# Two Either-Or Shapes in an Environment's `config`: A Comparison

The `anthropic_beta_environments` data source of the Anthropic Terraform provider describes each environment's configuration in a read-only `config` attribute. Two pairs of alternatives appear inside it: the environment type and, for cloud environments, the network policy type.

## Anthropic Cloud versus self-hosted

An environment's configuration is either Anthropic Cloud or self-hosted.

| Nested attribute | What its schema contains |
|---|---|
| `cloud` | `networking` (network configuration policy) and `packages` (package manager configuration) |
| `self_hosted` | No attributes are listed |

## Limited versus unrestricted networking

Under `items.config.cloud.networking`, the policy type is one of two nested attributes.

| Policy type | What its schema contains |
|---|---|
| `limited` | `allowed_hosts`, `allow_mcp_servers`, `allow_package_managers` |
| `unrestricted` | No attributes are listed |

Both pairs are lopsided in the same way: one side carries detail, and the other has an empty schema.

## Comparing the three `limited` attributes

The `allowed_hosts` attribute is a List of String that specifies the domains the container can reach. The other two attributes are Booleans, and each one permits outbound access beyond what `allowed_hosts` lists. They differ in the destination. With `allow_mcp_servers`, the extra access goes to the MCP server endpoints configured on the agent. With `allow_package_managers`, it goes to public package registries such as PyPI and npm. A reader who looks only at `allowed_hosts` can therefore miss destinations that the two Booleans permit.